**`--trust-workspace`**

`--trust-workspace [bool]` (variable `SELF_HOSTED_RUNNER_TRUST_WORKSPACE`) is on by default on the Claude Code self-hosted runner, in public beta on Team and Enterprise plans. While it is on, the runner honors a repository's `permissions.allow` and `additionalDirectories`. Setting `false` ignores both. It also ignores the repository's hooks on v2.1.319 or later, and its `model` and access-granting `sandbox.*` keys, such as `sandbox.network.allowedDomains`, on v2.1.339 or later. A wrapper script or runner `command` hook must pass on `CLAUDE_CODE_IGNORE_PERSISTED_TRUST`, or it can undo `false`.

```
--trust-workspace false
```